Under 5,000 tokens is the recommended length for the guidance that a custom skill gives Claude. Within that space, an author explains clearly what Claude should do, shows usage examples, and spells out whatever rules or constraints the skill imposes. YAML frontmatter alone does not complete the skill's required file, because this markdown-formatted content must be present too. It forms the instructions portion of `SKILL.md`.